**One constant, one exception**

A fleet-tracking vendor keeps the model name in a single constant. The string `claude-opus-5-6` worked in the team's Claude API prototype, and now the production service is moving to Amazon Bedrock. Can the constant stay as it is?

It cannot. Amazon Bedrock (bedrock-runtime) is the only platform where Claude Opus 5.6 has a different model ID. A small Python lookup captures the rule:

```python
def opus_model_id(platform):
    if platform == "bedrock-runtime":
        return "global.anthropic.claude-opus-5-6"
    return "claude-opus-5-6"
```

The plain ID applies on the Claude API, Microsoft Foundry, Claude Platform on AWS, and both the Google managed and Anthropic managed forms of Claude Models on Google Cloud. Note that "running on AWS" is not the deciding test: Claude Platform on AWS uses `claude-opus-5-6`, while bedrock-runtime needs the `global.anthropic.` prefix.